Newly hired as an analyst at a logistics company, a graduate inherits dozens of reports and has no idea which measures the business officially tracks or whether the tables behind them can be trusted. The Datarails FinanceOS connector for Claude covers each part of her problem. According to its marketplace listing, users can discover the business metrics their organization has defined and check their health, so she can ask Claude which metrics exist and how they are doing. She can also have Claude aggregate and filter the raw finance tables, for example totaling figures for one period. And she can profile data quality, examining the fields in a table before relying on them. All of this happens through plain-language questions, and the connector is read-only.